Taking a set of current git changes all the way to an open pull request is laid out as four steps in one Claude Code command. Claude is told to begin by making a new branch if it is on main. It then makes a single commit with an appropriate message, pushes the branch to origin, and creates the pull request with this command:

```bash
gh pr create
```

These instructions belong to commit-push-pr, found at `.claude/commands/commit-push-pr.md` in the anthropics/claude-code repository.